Ngozi is writing the launch email for a plugin her recruiting firm built on its Claude Team plan. Developers tested it in Claude Code, and her draft lists everything it did for them. Most recipients, though, are recruiters who only use claude.ai chat. She is also unsure whether they need a separate, trimmed-down build.

They don't need one. One plugin folder works for both chat and Cowork users and Claude Code developers, since every surface ignores the components it doesn't load. The consequence is that a behavior seen in Claude Code may not appear in chat. Before telling chat-only colleagues what the plugin will do, Ngozi should check every component it includes against Anthropic's "Plugin feature support across platforms" page and describe only what loads there. This holds for organization rollouts on Team and Enterprise plans.